**Q: Our overnight refactoring agent on Claude Fable 5.2 sometimes struggles at `high` effort. Do I jump straight to the top setting?**

No, try `xhigh` first. Claude Fable 5.2 has two effort (thinking depth) levels above its API default of `high`, and they serve different purposes. `xhigh` is intended for your hardest long-running coding and agentic work, which describes an overnight refactor, but the condition is a gain you have measured. Run the job at both levels, compare, and keep `xhigh` only if results improve.

`max` is reserved for two cases: measuring the ceiling of what Claude Fable 5.2 can do, and the rare task where neither time nor token use matters. A recurring production job seldom falls into either case.